Lena is a freelance developer writing a proposal for a client who wants a document-sorting tool built on the Claude API. The client asked how much traffic the tool could handle and how that might change as the business grows. So far she has pieced an answer together from forum posts and a colleague's memory, and the pieces disagree.

The Claude Platform Docs are where she should read more: they cover Claude API rate limits and usage tiers. For her own account's tier and current limits, the Claude Console shows the values. Her proposal can already state a few points. Tiers are assigned automatically, higher limits can be requested in the Claude Console after usage reaches at least 50% of current limits, and custom limits or committed capacity go through Anthropic's sales team.